Field technicians at a heating-repair firm ask a phone assistant about fault codes, and every question carries the same 200,000 tokens of service manuals to Claude Opus 5.6. At the base input price of $4 per million tokens, that is $0.80 per question for text that never changes.

Prompt caching fits: the repeated content is written to a cache and then read back at a lower price. On Claude Opus 5.6, a 5-minute cache write costs $5 per million tokens, a 1-hour cache write costs $8 per million tokens, and a cache read costs $0.20 per million tokens, which is 5% of this model's base input price.

For the manuals, a write costs $1.00 (5-minute) or $1.60 (1-hour), and each read costs $0.04. The read percentage differs by model, so these numbers hold for Claude Opus 5.6 specifically.